**When a hook cannot turn on bypass mode in Claude Code**

A hook cannot grant bypass mode to a session that lacked it at launch. The switch is also refused in a session started in restricted mode, or where `permissions.disableBypassPermissionsMode` has disabled bypass mode. Availability comes from starting with `--allow-dangerously-skip-permissions`, `--dangerously-skip-permissions`, or `--permission-mode bypassPermissions`, or from `permissions.defaultMode: "bypassPermissions"` in managed, user, or `--settings` settings. Even a successful switch is never stored as `defaultMode`. These rules govern a `PermissionRequest` hook's `setMode` entry whose mode is `bypassPermissions`.